**Q: I have a Max plan, so I assumed Claude Code always draws from my included usage. Why am I seeing API charges?**

Check whether an `ANTHROPIC_API_KEY` environment variable is set on your system. Having a subscription doesn't guarantee that Claude Code uses it: when that variable is present, Claude Code authenticates with the API key instead of your Claude subscription. The work then produces API usage charges and does not draw on the usage included in your plan. This behavior is the same for Pro, Max, Ultra, Team, and Enterprise subscriptions. The Claude Help Center article "Managing API key environment variables in Claude Code" has more information on handling the variable.